`Bun.serve` starts the HTTP listener of a two-way Claude Code channel webhook server, the local MCP server that forwards events to Claude and streams replies back. In this TypeScript setup it listens on port 8788, binds to `127.0.0.1`, and sets `idleTimeout: 0` so that idle Server-Sent Events streams are not closed:

```ts
Bun.serve({
  port: 8788,
  hostname: '127.0.0.1',
  idleTimeout: 0,  // don't close idle SSE streams
  async fetch(req) {
    // request handling
  },
})
```

The loopback binding blocks other machines but not browser pages on the same machine, so the handler still needs `Host` and `Origin` checks. Channels are in research preview; Team and Enterprise organizations must explicitly enable them.